A premium that is owed only on commitments a customer chooses to buy, and only while those commitments are saving the customer money, is how Archera describes its pricing in the Claude marketplace. The commitments in question are its Guaranteed Commitments, standard cloud commitments backed by Archera. Visibility, forecasting, planning, automation and native commitment management carry no charge; Archera calls them "free forever."